**Can I flip a script from AWS request signing to an API key without editing it? It builds its Claude Platform on AWS client with no credential arguments.**

Yes, export `ANTHROPIC_AWS_API_KEY`. When nothing is passed at creation, the beta Claude Platform on AWS client checks that variable (step 4 of its credential precedence) before the default AWS credential provider chain (step 5). With the variable set, requests carry an `Authorization: Bearer` header and are not signed with SigV4, AWS's Signature Version 4 scheme.

The same rule can surprise you in reverse: a forgotten `ANTHROPIC_AWS_API_KEY` overrides credentials the default chain would have supplied. Unset it to return to SigV4. API key use also requires the `aws-external-anthropic:CallWithBearerToken` IAM action.